**Keeping generated DOCX code concise**

Verbose variable names, redundant operations and unnecessary print statements are the things Claude is told to leave out when it generates code that operates on DOCX (Word) files, and the positive instruction beside them is "Write concise code." These rules are the Code Style Guidelines of the DOCX skill, a set of custom instructions that Anthropic published as an example in "How to create Skills: Key steps, limitations, and examples" on November 19, 2025.